**Does Claude's cache compare meaning or exact content?**

*My replayed `tool_use` blocks hold the same keys and values every time, so I figured they count as equal even if the order shifts.*

The comparison is exact. A prompt cache hit on the Claude API requires 100 percent identical content, all text and images included, up to and including the block marked with cache control. Equivalent meaning is not enough.

Key order inside `tool_use` content blocks is part of that match. Some languages, for example Go and Swift, randomize key order during JSON conversion, so one logical tool call can be serialized two different ways on two requests, which breaks the cache. Make the key ordering in those blocks stable, then watch `cache_read_input_tokens` in the response's `usage` to confirm that reads come back.